AnythingMCP, a Claude marketplace plugin that turns business APIs into tools Claude can use, has a group of ready-made connectors for German and European business software. Its listing names weclapp, DATEV, easybill, Billbee, Xentral, Personio, Lexware, Shopware, ScopeVisio, Odoo, Bitrix24 and Deutsche Bahn in that group. SAP also appears on the listing, in the opening description of the systems AnythingMCP connects Claude to. These connectors are part of a catalogue of 180+ that are each added with one click.